Hannah manages a coffee brand. On a single morning she may want product data from online stores, then social posts, then press coverage, and each kind of source calls for different handling. Nimble, a web search and extraction connector for Claude, has a feature for this called focus modes. There are five: shopping, social, news, geo and general. Each one tunes sourcing (where the data comes from) and extraction (how it is pulled out) for its domain. By their names, shopping, social and news line up with Hannah's three errands. Nimble's Claude marketplace listing gives the benefit this way: "agents get task-ready data without extra LLM parsing calls", that is, without further calls to a large language model to parse the results.